**Effort sensitivity: how it is measured**

Effort sensitivity is the third signal of the round-0 diagnostic in a Claude cost-reduction search, alongside output-token share and turns per task. Measuring it takes one or two cheap cells, each an eval run of the old model at an effort level other than the baseline's. These runs happen before any money goes to the model × effort grid. The result helps classify the workload as effort-sensitive or effort-flat.